Priya maintains a payments library and runs a Python script that asks Claude to fix bugs in it. Her team has written down naming rules and house style, but she keeps pasting them into every prompt by hand, and the copies drift out of date.

The Claude Agent SDK, which embeds Claude Code's agent loop in your own application, can load a project's CLAUDE.md file, skills and filesystem hooks. With those loaded, the agent follows the project's conventions automatically. In the Python SDK, Priya sets `setting_sources` to include `"project"`, which loads them from the current directory:

```python
from claude_agent_sdk import ClaudeAgentOptions

options = ClaudeAgentOptions(
    setting_sources=["project"],  # Load CLAUDE.md, skills, hooks
)
```

She passes `options` to `query()` and runs the script from the repository folder. The TypeScript SDK equivalent is `settingSources: ["project"]`.